# Long conversations in Claude: the context window and automatic context management

Two separate kinds of limit apply to Claude. Usage limits govern quantity over time: how much a person can use Claude across all of their conversations. Length limits govern a single conversation, namely how long, deep and complex it can become. The length limit comes from the context window, which is the amount of information Claude can work with in one chat and which acts as its working memory.

Automatic context management is the feature that addresses the length side. As a conversation nears the context window limit, Claude writes a summary of the earlier messages and carries on, so long exchanges feel more natural and are interrupted less often. The feature has one prerequisite: code execution must be enabled. Users without code execution don't get automatic context management.

Summarizing doesn't discard anything from the chat. The full history is preserved, and Claude can reference it after the summarization has taken place. A decision made near the start of a long planning conversation therefore remains available to Claude later on.

The visible sign of the feature is an occasional indication that Claude is "organizing its thoughts." When that appears during a long conversation, automatic context management is doing its job.

The mechanism doesn't remove length limits entirely. Rare edge cases may still run into the context limit even when code execution is enabled, and a very large first message is one example of such a case.